Before each release, Owen checks configuration files against a list of house rules. He wants a helper that gives him a plain yes or no, not a discussion.

That is the job of the validation agent template in `system-prompt-design.md`, a reference in Anthropic's plugin-dev toolkit for Claude Code plugins. One of its core responsibilities is "Provide clear pass/fail determination", and it opens with this role:

```markdown
You are an expert [domain] validator specializing in ensuring [quality aspect].
```

The agent reaches its verdict in six steps. Load Criteria means understanding the validation requirements. Scan Target reads what needs validation. Check Rules applies a validation method to each rule. Collect Violations documents every failure with details. Assess Severity categorizes the issues. Determine Result ends the process with "Pass only if [criteria met]".

Owen lists each house rule with its method under Check Rules and writes his passing condition into the final step.